Several identifiers are in scope when a library catalogue service replies to its agent's shelf lookup: the session's, the tool's name, and the library's own request number. The developer is unsure which one ties the reply to the question.

For Claude Managed Agents in the Java SDK, `customToolUseId` on `BetaManagedAgentsUserCustomToolResultEventParams` must be the id of the `agent.custom_tool_use` event being answered, a value such as `sevt_abc123`. That event is how the session asks the client to run a custom tool. The session id goes elsewhere, as the first argument of `send`.

```java
client.beta().sessions().events().send(session.id(), EventSendParams.builder()
    .addEvent(BetaManagedAgentsUserCustomToolResultEventParams.builder()
        .customToolUseId("sevt_abc123") // the agent.custom_tool_use event's id
        .addTextContent("Two copies on shelf B4.")
        .build())
    .build());
```

The event's `evaluated_permission` is checked beforehand: an `ask` needs confirming before the tool runs, and a `deny` is neither run nor answered.